A procurement officer at a health system has approval to bring in Anthropic's AI and needs to tell finance which routes exist for getting it. Anthropic names two for healthcare customers: they can access Claude via Claude for Enterprise and via the Claude Platform. Both appear under "Get started with Claude" on Anthropic's Claude healthcare solutions page, next to a "See pricing" link. The top of that page also carries "Get started" and "Contact sales" options. The officer's request to finance can therefore list Claude for Enterprise and the Claude Platform as the two access routes that Anthropic states for healthcare customers, with pricing details to come from the linked page.